An IT administrator at an architecture firm wants Claude to skip SharePoint documents tagged with a certain label, even for staff who can open them, and wonders whether she can then stop maintaining site permissions.

The local Microsoft 365 connector in Claude Desktop handles the first part. She adds each Microsoft Purview sensitivity label's GUID to `sensitivityLabels` in the connector's `managedMcpServers` entry:

```json
"sensitivityLabels": [
  { "labelId": "LABEL_GUID_1", "effect": "block" }
]
```

Claude is then restricted from reaching files with those labels, even when the signed-in user normally has access. Files are checked from Claude Desktop 2.37337.1 and email from 5.1231.0. Versions before 2.37337.1 ignore the list.

She should keep the permissions. The list doesn't cover every file or surface, so it should not replace the firm's own access controls.